How much an unattended latency run can establish about a Claude API application depends on the money available. With little to spend, the result shows which way each change moves the wait and roughly how far, without precise figures. Provided the project has an eval to check output quality, `/claude-api latency-optimize` uses the named budget for a measured search, scaled down until it fits, and states plainly when the findings are only directions of approximate size.